**How to Work Through the Settings of a Zoom General App**

The General App is the modular app type on Zoom Marketplace, so a developer selects the pieces that an integration requires. The checklist below covers four areas described in the App Types reference of the partner-built Zoom plugin for Claude, found in Anthropic's knowledge-work-plugins repository.

1. **Pick the surfaces.** A surface is a product context, meaning a Zoom product that the app can interact with. Choose from Meetings, Webinars, Rooms, Phone, Team Chat, Contact Center, Whiteboard, Virtual Agent, Events, Mail and Workflows.

2. **Decide whether the app runs inside the Zoom client.** Apps that run inside the client are called Zoom Apps, and they are a feature that a General App can include. If the goal is an in-client app, build a General App plus Zoom Apps.

3. **Configure the Access tab.** Three settings are configured there. The Secret Token is used to verify webhook notifications. Event Subscription covers webhooks. WebSockets provide real-time event connections.

4. **Define the scopes.** Scopes determine which API methods the app can call. They are restricted to specific resources, and Zoom reviews them during app submission.

For an app meant to run inside the Zoom client, interact with Team Chat and receive webhooks, the checklist yields Team Chat as a surface, Zoom Apps as an included feature, Event Subscription and the Secret Token in the Access tab, and scopes for the API methods that the app calls.